A 403 Forbidden for insufficient scope, with type `permission_error`, is what the Claude Compliance API returns when the key in `x-api-key` is valid but carries no scope the endpoint accepts. Its message uses labels. `Got:` lists the key's scopes. `Needed one of:` lists scopes of which a read endpoint accepts any one. `Needed:` names the scope a delete endpoint requires. The scopes can be compared without opening the Claude Console or claude.ai.

```text
Missing required scopes. Got: ['read:compliance_user_data'] Needed one of: ['read:compliance_activities', 'read:org_audit']
```